You expected a name field for your new Claude Developer API key, but the dialog on the Claude Console's API keys page is proposing different ways to connect. This can happen right after clicking **Create key**. To continue to naming the key and setting its expiration, linked account and scope, click the option labeled **Somewhere else**.